**Where team procedures go in Claude Code**

A more capable model understands engineering better, but it still has no way of knowing your team's release steps, the contents of your incident runbook, or your preferred style for API docs. Claude Code has a place for that kind of procedure and team knowledge: a skill. Each one is saved as `.claude/skills/<name>/SKILL.md`, so a release procedure could live at `.claude/skills/release/SKILL.md`. Anything Claude could discover by itself should be left out of the skill, just as it should be left out of `CLAUDE.md`.